# Why Okta SSO Logins Can Miss a Provisioned Claude Seat

Claude decides which provisioned seat belongs to a person signing in through single sign-on (SSO) by comparing email addresses. Email is the primary identifier, and the two values must be an exact string match.

In Okta, those two values come from settings that are configured independently. SCIM provisioning, which creates the person's account in Claude, is mapped under **Provisioning → To App**. SAML or OIDC sign-in is set up under **Sign On**. Each tab can draw its email from a different profile field.

Three Okta attributes are commonly involved:

| Attribute | Role |
|---|---|
| `user.login` | The default SCIM `userName` mapping, and sometimes the NameID. It can hold a plain username such as `testuser1` instead of an email address. |
| `user.email` | The recommended source for the SAML or OIDC email claim. |
| `appuser.email` | An app-level override of the user's email, used in custom app-level attribute mappings. It can override the user profile value. |

A frequent mismatch has SCIM sending `user.login` while SAML asserts `user.email`. SSO authentication then succeeds, but Claude finds no provisioned account with that address.

What the person sees next depends on whether the organization restricts organization creation, which is the recommended setting. When it is restricted, the person is stopped with "Account creation is blocked". When it is not, the person bypasses the organization entirely and creates or lands on a free personal account instead of the provisioned seat.

This scenario affects Claude Enterprise plans and Console organizations that use SCIM provisioning. Team plans have no SCIM provisioning, so the mismatch does not arise there.